**Long-time API dev here. My understanding is that HIPAA eligibility blankets the whole request payload. Why would Claude's strict tool schemas be carved out?**

The carve-out comes from how the schema is handled. When a tool sets `strict: true`, the Claude API compiles its `input_schema` into a grammar and caches the compiled schema separately from message content, for up to 24 hours since last use. Those cached schemas do not receive the same protected health information (PHI) protections as prompts and responses.

So strict tool use is HIPAA eligible, yet PHI must not be included in tool schema definitions. Prompts and responses are the only place for PHI, because HIPAA safeguards protect it there.